A genealogy website's developer is scripting a backup of the family-tree exports from one agent session. The script knows the session ID, but so far it finds the storage by guessing at the most recent volume on the host.

Guessing is unnecessary on a Docker Compose deployment of self-hosted Claude Managed Agents. The volume behind a session's `/workspace` follows a fixed pattern:

```
<project>-ws-<session-id>
```

The script joins the project name, `-ws-`, and the session ID to get the exact volume. It can then mount that volume read-only and copy the exports with a tool that doesn't follow symbolic links, such as `tar`. The pattern holds for Docker Compose only, since Kubernetes deployments use `workspace-<sandbox-name>`. A session that has no `/workspace` volume has nothing to mount, because its files go with its sandbox.